**Worked Example: Styling an Arcade Leaderboard**

Suppose Claude is generating the frontend for an arcade-game leaderboard and has been given the prompts in `prompts/FRONTEND_AESTHETICS_GUIDE.md`, a file from Anthropic's archived `riv2025-long-horizon-coding-agent-demo` repository. The leaderboard and the particular picks below are illustrative, while the rules behind them are the guide's.

**Typeface.** The `<use_interesting_fonts>` block calls for one distinctive typeface as the primary voice, with the app designed outward from it. For the leaderboard, that means settling on a single face that suits an arcade setting before anything else, and loading it with Google Fonts.

**Theme.** The `<use_interesting_themes>` block supplies candidates. Its cultural aesthetics are Cyberpunk, Solarpunk, Vaporwave and Dark Academia, and its design movements are Y2K, Brutalism, Memphis and Swiss International. In this example Vaporwave is selected as the primary theme.

**Palette.** Under the guide's implementation approach, the primary theme defines the core color palette, so Vaporwave sets the leaderboard's colors. They are then applied through backgrounds, borders, shadows and gradients. A muted, safe version of the palette would go against the instruction to commit to bold choices.

**Background.** The `<use_creative_backgrounds>` block matches patterns to context. An arcade leaderboard falls under Retro/Gaming, for which the guide lists animated grids, scan lines and neon glows, and an animated grid is chosen here.

**Other briefs.** A different app would land on a different line of the same list. A Tech/Cyber context points to circuit patterns, data streams and matrix effects. Nature/Organic points to particle effects and flowing shapes, and Minimal points to subtle gradients and breathing effects.